**Choosing the column to search after validation**

With a validated ID token in hand, a Sign in with Claude (beta) back end has to find the matching row in its user table. Email is the wrong column for this lookup. The right one holds an identifier that remains constant for a person within a single OAuth app and differs in any other app, so even one team's test app and production app see separate values. A hit means that the app can start its own session for that account. The identifier is the `sub` claim.